How much should the subject line of a demand letter give away? A paralegal at a small brewery wonders this after writing a long heading that hints at her team's plans. The cease-desist skill of the ip-legal plugin, in Anthropic's claude-for-legal repository, has a rule for the top of a cease-and-desist letter: the Re: line is concise and does not reveal privileged strategy. Its template is:

```
Re: Unauthorized use of [MARK] (US Reg. No. [•])
```

The opening comes next and has four jobs. It identifies the sender, the right being asserted, the registration if there is one, and the fact of the letter. Fuller detail about the right, such as a trademark's class and first-use date, belongs in the part of the letter that follows the opening.